# Worked example: tracing where each setup value comes from in the Long-Horizon Coding Agent Demo

An engineer configuring anthropics/riv2025-long-horizon-coding-agent-demo, an archived system in which a Claude agent builds apps on AWS Bedrock AgentCore, has to carry values from command output into settings.

She begins with values of her own. After `cp Makefile.local.example Makefile.local`, she fills in AWS_PROFILE, AWS_REGION, VPC_ID and GITHUB_REPO. The README advises reviewing the IAM policies, the agent's command allowlist and the test-verification gates against one's own threat model before deploying to any account with real workloads or data, since the code is a starting point and not a production-ready template. She does that review first.

Next she runs `make deploy-infra`, which deploys ECR, S3 buckets, CloudFront and IAM roles through CDK. Six outputs go to GitHub Actions. Three role ARNs become secrets: `AWS_AGENTCORE_ROLE_ARN` for invoking AgentCore, `AWS_PREVIEW_DEPLOY_ROLE_ARN` for deploying previews, and `AWS_INFRA_DEPLOY_ROLE_ARN` for deploying agent-written CDK infrastructure. Three become variables: `PREVIEWS_BUCKET_NAME`, `PREVIEWS_CDN_DOMAIN` and `PREVIEWS_DISTRIBUTION_ID`, the CloudFront distribution ID for cache invalidation.

With the Docker image pushed, she runs `make create-runtime`, a first-time-only step. The runtime ID goes to two places. She copies `agentRuntimeId` into Makefile.local as AGENT_RUNTIME_ID, runs `make update-runtime-env`, and stores the ID in the GitHub variable `AGENTCORE_AGENT_ID`.

The remaining settings are not CDK outputs. The secrets `AWS_ACCESS_KEY_ID` and `AWS_SECRET_ACCESS_KEY` come from an IAM user. The variables left are `AWS_REGION`, `APP_CDK_STACK_NAME` for the agent-generated app's stack, and `AUTHORIZED_APPROVERS`.